Bits Investigation is an agent that produces root cause analyses of production incidents. The customer behind it, quoted on Anthropic's Claude Platform page, called Claude Fable 5.1 "a leading model" for its incident investigation evals. Those evals use real production incidents and check the agent's output against root causes identified by the customer's engineers. In them, the customer said, Fable 5.1 showed stronger reasoning than Opus 5 and successfully diagnosed the most complex production incidents it had tested.